Tomás, a support engineer investigating a bug report, has been copying the agent's first answer into the text of his second prompt so that the follow-up makes sense. With the Claude Agent SDK for Python he can drop that workaround by running both turns through one `ClaudeSDKClient`, the client that retains conversation history.

Each turn has two steps. He sends a prompt with `await research_agent.query(...)`, then loops over `research_agent.receive_response()` to gather messages until the agent finishes. A second pair placed inside the same `async with` block remembers the first result.

```python
from claude_agent_sdk import ClaudeAgentOptions, ClaudeSDKClient

messages = []
async with ClaudeSDKClient(
    options=ClaudeAgentOptions(model="claude-opus-5-5", allowed_tools=["WebSearch"], setting_sources=[])
) as research_agent:
    await research_agent.query("Search for reports of this library's timeout bug")
    async for msg in research_agent.receive_response():
        messages.append(msg)
    await research_agent.query("Based on those reports, which fix is most common?")
    async for msg in research_agent.receive_response():
        messages.append(msg)
```